**`ant__` on a tool that already exists: effect on sessions**

`ant__` can appear at the start of a Claude Managed Agents (beta) custom tool's name if the tool already exists, even though new custom tools can't use the prefix. A custom tool is one that you define and your application runs. Sessions that already exist carry on unaffected. Creating a new session is different: if such a tool is on the session's agent once any overrides have been applied, the request is refused with a 400 error.